# What Claude Code in the terminal exports to an organization's OpenTelemetry collector

An organization that manages Claude Code in the terminal from the Enterprise Admin Console can receive telemetry at its own OpenTelemetry collector. An administrator turns this on by filling in **OTLP endpoint**. The data then travels from the developer's computer straight to the collector and does not pass through Anthropic.

**Signals.** Metrics and logs are sent once the endpoint is set. Traces are added when **Export traces** is on.

**Content.** Five kinds of content stay out of the export until they are selected under **Content capture**: prompts, responses, tool details, tool content, and raw API bodies. The choices overlap. Selecting prompts brings responses along. Raw API bodies contain full requests and responses, so selecting them exports prompts, responses, and tool content whether or not those were selected.

**Who the record is about.** Every record carries `process.owner`, the computer's user name. A second attribute, `enduser.id`, is present unless **End-user attribution** is off. Its value is the name from the developer's sign-in to the organization's gateway, its identity provider, or Microsoft Entra ID. Otherwise, it is the email address of the developer's account.

**Which computer it came from.** The attributes `host.name` and `host.id` hold the computer's name and ID. They appear when the organization's JSON settings in the console set `OTEL_RESOURCE_INCLUDE_HOST` to `1` in `env`, and they require Claude Code 2.1.336 or later. The organization's value wins over the value in the developer's settings and in the computer's managed settings. The variable also has an effect when **OTLP endpoint** is empty: the computer's name then goes to whichever collector the developer's settings or the computer's settings name.